Oliver's custom Claude Approvals classifier rated a harmless pull request as high risk during testing. He assumes he has to merge a correction before he can find out whether it worked.

No merge is needed for that. `/eval-builder classifier`, the Claude Code command that checks a classifier's answers on past pull requests, is meant for use before merging. To fix a wrong answer, Oliver changes the classifier's files in his working tree and runs the eval again. For a classifier named `change_risk`, the command is:

```text
/eval-builder classifier change_risk
```

Classifier evals count toward usage, as code review evals do, so each rerun adds to his total. The command is in public beta and needs a Claude subscription, Claude Code v2.1.346 or later, and a classifier whose `outputs` key uses `criteria` or `ordinal` types.